**Finance wants per-job costs to be predictable. If I give Claude Opus 5.6 a 50,000-token task budget, is 50,000 the worst case?**

No. A task budget (beta on the Messages API, header `task-budgets-2026-03-13`) is a soft hint rather than a hard cap. Claude Opus 5.6 sees a running countdown of the tokens left in the agentic loop and paces itself to finish gracefully, but it may occasionally go past the budget when it's midway through an action that would be more disruptive to interrupt than to complete.

Treat 50,000 as the target, not the maximum. The budget alone can't guarantee a cost or latency ceiling. The enforced limit on generated tokens is `max_tokens`, which applies to each request and truncates the response when reached.